**How the judge takes in a round's results in `/math-proof:siege`**

In the siege skill of the math-proof plugin, a judge sub-agent plans each round of work on a mathematics problem, and independent workers answer its queries in files under the run directory DIR. The plan brief, which instructs the judge, sets out how to handle what came back.

1. **Read the context before the results.** Start with the problem, your notes, the summary, the ledger and the index, and only then open the previous round's result files. Read every file once and completely.

2. **Find each query's status in `DIR/index.md`.** A line has the form `query | status | abstract`, and it may continue with `| re-run: status | abstract`. Where a re-run status appears, it is the one that holds.

3. **Drop the end marker.** A finished result file closes with the bookkeeping line `=== END OF ANSWER … ===`. It is not mathematics and stays out of anything you splice or quote.

4. **Screen the files, from round 2 onward.** Check that each is a genuine attempt at its query. Refusals, empty or near-empty files, off-topic text and work on a different problem fail the test. A wrong, weak or incomplete answer passes, because this is screening and not grading.

5. **Record the verdicts** in `DIR/judge/screen_r{r-1}.md`, one line per query, in exactly these forms:

```
round{r-1}_q{k}: OK
round{r-1}_q{k}: DEGENERATE: one-line reason
```

A query whose status is no answer gets `DEGENERATE: no answer`. A partial file, left by a worker cut off part-way, faces the same test as a finished one, and being unfinished does not make it degenerate. Every file marked DEGENERATE is ignored for the rest of the step.